A platform lead at a logistics company is designing how his team's Claude Code cloud sessions will run inside their own network, and he wants to know what shapes the runner pool can take.

Claude Code self-hosted environments, in public beta on Team and Enterprise plans, offer two scaling approaches. A runner is the process you deploy to execute those sessions.

- **Fixed fleet**: he runs a static set of runner replicas and scales it on the Prometheus metrics that each runner serves.
- **On-demand runners**: the `claude self-hosted-runner orchestrator` subcommand calls his `spawn-runner` hook to boot one runner per queued session.

Either way, his own orchestrator decides when to add or remove runners. He also has to size for the one-owner-per-runner lock, which makes the minimum replica count equal to the number of concurrently active users and Claude Tag agents.